The GitHub App path is how GitHub access is configured for Claude Tag, and it differs from the GitLab setup. GitLab has no Claude app to install. An admin instead gives Claude its own GitLab user and adds that user's personal access token as a connector. The GitLab connector is API-only, so over HTTPS, cloning a private project or pushing to any project fails; cloning a repository into the session workspace requires connecting it through GitHub.